# Tool Result Clearing: The Five Options

Context editing is a beta feature of the Claude API, enabled with the `context-management-2025-06-27` beta header. It removes selected content from conversation history before the prompt reaches Claude. One of its strategies, tool result clearing (`clear_tool_uses_20250919`), suits agentic workflows in which old tool results are no longer needed. Five options govern it.

**`trigger`** decides when the strategy activates. Clearing starts once the prompt goes past this threshold. The default is 100,000 input tokens, and the value can be expressed in `input_tokens` or in `tool_uses`.

**`keep`** decides how much survives. It counts recent tool use/result pairs and defaults to 3 tool uses. The oldest interactions go first, so the pairs left in context are the newest.

**`clear_at_least`** has no default value. When set, it is the smallest number of tokens that one activation must clear. If the API cannot reach that amount, it does not apply the strategy at all. The option exists because clearing breaks the prompt cache, and a floor helps make that break worthwhile.

**`exclude_tools`** is also unset by default. It takes a list of tool names, and the uses and results of those tools are never cleared. This protects context that matters throughout the conversation.

**`clear_tool_inputs`** defaults to `false`. In that state only results are removed, and Claude's original tool calls remain visible. Turning it on clears the call parameters together with the results.

A request that gives only `{"type": "clear_tool_uses_20250919"}` runs with all of these defaults.